In claude.ai, the page called spend by project or tag (claude.ai/admin-settings/usage/projects) shows totals and provides a CSV file, with no programming involved. It is limited to the periods that it offers. Its totals take in tags on chats and sessions, whereas the Usage and Cost Analytics API's beta reports by project and project tag, available to Claude Enterprise organizations, count only the tags set on a project itself.